Manual mode plus the Bash sandbox in auto-allow mode is a Claude Code setup for local iteration with fewer permission prompts and no classifier reviewing actions. It relies on the built-in Bash sandbox, which is available on macOS, Linux, and WSL2. Start the session in Manual mode:

```bash
claude --permission-mode default
```

Then run `/sandbox` inside the session and select auto-allow. The setup reduces prompts without eliminating them, since some commands still prompt.